Claude's saved thinking stays matched to a conversation only while what was already sent remains untouched. For an app on the Claude API, that rules out edits in three places during the chat: the functions Claude can use, known as tools; the system prompt; and the list of messages, covering both the user's messages and the replies Claude wrote.